**We haven't hooked up DocuSign yet. Does that mean the Small Business plugin's contract review is a dead end for us?**

It isn't, because the skill has a fallback. The contract-review skill in Anthropic's Small Business plugin (anthropics/knowledge-work-plugins) normally pulls envelopes through the DocuSign MCP connector. When DocuSign is not connected, the skill tells Claude to respond with this message:

```
"DocuSign isn't connected — paste the contract text or attach the file directly."
```

You can then supply the contract yourself, either as pasted text or as an attached file. The skill's `docusign-fetch.md` reference prescribes the same message for a second case, when the envelope is not found.